A backend developer adding a feature to the Anthropic Python SDK dislikes writing it twice, once for blocking callers and once for those who await. He drafts a single function that works out at runtime which kind of caller it has. The CLAUDE.md in the anthropic-sdk-python repository rules that design out.

The SDK keeps sync and async as separate classes of the same shape. `Anthropic` pairs with `AsyncAnthropic`, and `BetaFunctionTool` pairs with `BetaAsyncFunctionTool`. A contributor should not write one function that checks `inspect.isawaitable` or a mode flag.

The document's answer to duplication is to share the pure logic and write two thin wrappers around it, one for each class. A method on an `Async*` class keeps the sync method's name, as `AsyncAnthropic.close()` does.